Two ideas compete for a slot on the roadmap of a recipe app. One rests on a single survey in which people said they wanted voice search. The other, a faster shopping list, shows up in support tickets, interviews and usage logs. The analyst comparing them needs to say which finding deserves more confidence.

When scoring opportunities, the synthesize-research skill in Anthropic's product-management plugin includes evidence strength, the question of how confident the team is in a finding. It gives two rankings: multiple sources rank above a single source, and behavioral data ranks above stated preferences. The skill notes that what people do often differs from what they say they want.

By both rankings, the shopping list scores higher on evidence strength, since several sources support it and one of them records actual behavior.